A product manager at a call-center software firm is scoping next quarter's work. He needs to know whether one Zoom JavaScript package has parts for phone features, chat and meetings, or whether his engineers must look elsewhere. The Rivet Reference Map, a file in the rivet-sdk skill of the partner-built Zoom plugin in anthropics/knowledge-work-plugins, answers from the TypeDoc module index of `@zoom/rivet`, Zoom's Rivet JavaScript package.

According to the map, that index lists seven modules: Accounts, Chatbot, Meetings, Phone, Team Chat, Users and Video SDK. Phone, Team Chat and Meetings match his three areas, and Chatbot is listed as a module separate from Team Chat. To see what each of the seven contains, his engineers can open the TypeDoc reference at https://zoom.github.io/rivet-javascript/modules.html.